Amara supports an order-lookup tool on an MCP server, and her test call with a twenty-digit ID is rejected before it reaches the tool. The MCP Inspector CLI is doing this on purpose. Wherever it JSON-parses a `--tool-arg` value, it refuses an integer past ±2^53 instead of silently rounding it. There are two ways to deliver the ID as a string. She can declare the property a string in the tool's input schema, so the text passes through as typed, or she can quote the value so that it parses as a JSON string:

```bash
mcp-inspector --cli node build/index.js --method tools/call --tool-name mytool \
  --tool-arg id='"12345678901234567890"'
```

The outer single quotes are for the shell, and the inner double quotes become part of the value.